Some models, Opus 5 among them, don't accept an effort level above `high` together with extended thinking (Claude's reasoning before a response) switched off. Claude Code handles this on the Anthropic API: for models it knows have that restriction, if you've turned thinking off and chosen a higher level such as `xhigh`, it sends effort `high` instead.